Granting Claude a team's GitHub repositories from a pipeline calls for reading a Claude Tag Bundle's current lists and sending back new ones. The Bundle repositories endpoints handle both steps, get and update, as part of the Claude Tag API (beta, limited to Claude Enterprise organizations). Updating needs an Enterprise Admin API key with `write:claude_tag`. Each list sent is replaced, so any repository left out of it is removed, while a list that isn't sent stays as it was. This Python SDK call adds `acme/web` alongside the existing write access entries:

```python
import anthropic

client = anthropic.Anthropic()

result = client.beta.organization.claude_tag.bundles.repositories.update(
    "capp_011CZkZjLP1cWxj5EtMmdgbq",
    repositories=["acme-labs/*", "acme/api", "acme/web"],
)
```